Lena, a Microsoft 365 administrator at a publishing house, copied a host name and port from a chat message into the telemetry address for the Claude add-ins. She left off the `https://` prefix, and no traces have shown up since.

Claude for M365 (the Claude add-ins for Excel, PowerPoint, Word, and Outlook) checks `otlp_endpoint`, the address of a custom OpenTelemetry collector, and refuses these malformed values:

- An invalid URL, such as one with a space in or just after the host name.
- A scheme other than `https://` or `http://`. With a host name and port but no `https://`, the browser reads the host name as the scheme.
- An address that leads to the add-in's own server, which happens when `https://` is missing or a stray space follows `https:`.

On Claude Enterprise or a direct-provider deployment, Lena should re-enter a full URL like `https://otel-collector.example.com`.